# Who created this session? Identity claims in Claude Code session tokens

A service that has verified a session token from a Claude Code self-hosted environment, a public beta feature on Team and Enterprise plans, next needs to know who is behind the session. The JWT, delivered in `CLAUDE_CODE_SESSION_ACCESS_TOKEN`, answers in two supported places: the claims in the `ccr:*` namespace, and the `act` claim, an object that holds an RFC 8693 delegation chain. Its `act.sub` field names the creator.

Creators come in two kinds. A user in your organization appears as `user:<id>`. Your organization's service identity appears as `agent:<id>`, and its tokens leave out four claims: `act.email`, `ccr:account_id`, `account_email`, and `account_uuid`.

A missing email doesn't reveal which kind you have, because both email claims are optional for user-created sessions as well. Anthropic stores `act.email` and `account_email` at session creation only if the credentials on the creating request include an email, and a session dispatched from the CLI can lack both. A stable lookup therefore keys on `act.sub` or `ccr:account_id`, and a session counts as user-created only when `act.sub` starts with `user:`. In Python, given the `payload` of a verified token:

```python
act = payload.get("act") or {}
creator_sub = act.get("sub") or ""
user_created = creator_sub.startswith("user:")
creator_email = act.get("email")  # may be None
```

Three flat claims repeat identity information at the top level of the token: `account_email`, `organization_uuid`, and `account_uuid`. They exist for backward compatibility and may be removed, so new code shouldn't depend on them. `account_email` adds nothing in any case, since it duplicates `act.email` and is absent whenever that field is. Tokens can also include further claims, and a service should ignore the ones it doesn't recognize.